**Q: I'm new to building on Zoom. When a REST call fails, should my app show users the raw error, and what happens if I get a code I didn't plan for?**

The partner-built Zoom plugin in the GitHub repository anthropics/knowledge-work-plugins recommends user-friendly error messages. The common-errors reference in its rest-api skill gives an example JavaScript function, `getUserFriendlyError(error)`, which looks up the Zoom error code (`error.code`) in an object called `errorMap`. A code with no entry gets the fallback text "An unexpected error occurred. Please try again."

```javascript
function getUserFriendlyError(error) {
  const errorMap = {
    1001: 'User not found. Please check the email address.',
    300: 'Invalid request. Please check your input.',
    201: 'Your session has expired. Please sign in again.',
    4700: 'Permission denied. Please contact your administrator.',
    200: 'Too many requests. Please try again in a few moments.'
  };

  return errorMap[error.code] || 'An unexpected error occurred. Please try again.';
}
```